**Q: I'm new to this and not sure what I'd even type. What do people ask Claude to do with Plus AI MCP?**

The Claude marketplace listing for Plus AI MCP, a plugin for making and editing PowerPoint decks with Plus AI, offers three example requests:

- "Use my PowerPoint template to create a presentation on the history of ChatGPT."
- "Give me three design-forward versions of slide 3."
- "Update this sales deck based on my call notes with ACME Corp."

The first builds a presentation on a topic from your own template. The second asks for alternative designs of a single slide, and the third revises a sales deck using call notes. Requests like these need a connected, eligible Plus AI account and use Plus AI credits.